**The HIPAA configuration for Claude Code and Cowork**

The HIPAA configuration for Claude Code (local mode) and Cowork (local mode) is a separate step that brings those products under a Claude Enterprise organization's Business Associate Agreement (BAA). Enabling HIPAA alone doesn't do this; the Primary Owner must also apply the configuration. Local mode means Claude Code in the terminal and the Code tab of Claude Desktop, and Cowork in Claude Desktop. The configuration is currently available only to organizations with an Anthropic account team. "Unified Claude Coverage for HIPAA customers" explains how to get it and prepare.